The "Add to Claude" option on the Sisense MCP listing in the Claude marketplace works only for Sisense Managed Cloud. It does not serve self-hosted Sisense. Customers who host Sisense themselves add a custom connector instead, using their own `/mcp` URL. The listing points them to this Sisense documentation page: https://docs.sisense.com/main/SisenseLinux/mcp-connect-ai-agent.htm